# How the floor schematic is built on each run of `daily-production-report`

The `daily-production-report` skill belongs to the Claude for Manufacturing plugin in anthropics/claude-plugins-official, a reference implementation that is not actively maintained. One part of the report is a floor schematic: the plant's floor redrawn with each machine's numbers placed where the machine stands. The skill gives Claude five steps to follow on every run.

1. **Find the layout.** Once `plant_setup.py find` has brought in the plant setup page, look in the plant profile at `profile_path` for the section headed `### Floor layout - <site>`. A layout without a `Layout version` line is treated as version 1. An unattended run never writes. When there is no layout, skip the schematic with a one-line statement and continue with the report.
2. **Read figures and calculate none.** For every `confirmed` machine, take its row from the report's figures block: OEE (overall equipment effectiveness), availability, performance, quality, downtime minutes and the start of any open outage.
3. **Colour the machines** by the plant's thresholds, taken from the profile's `OEE thresholds` line.
4. **Choose a density, then draw.** The number of confirmed machines drawn decides the mode: Full for up to 24, Compact for 25 to 60, By area for more than 60. The caption names the chosen mode, and the cutoffs are starting values to be tuned against real plants. The drawing is inline SVG built in code, with the numbers baked in and the canvas proportions set by `canvas_aspect`.
5. **Print four lists underneath**, each with its count: not on the floor plan, on the plan with no data, OEE not computable (with the reason), and mapping not confirmed.